**Eligibility in a promptable offering**

A promptable offering on Claude Platform gives your own customers (end customers) something close to general API access to Claude, and they decide what Claude is used for. For that reason, every end customer has to be eligible for Enterprise Frontier Safeguards (EFS) at the time you first serve them with EFS. Eligibility for zero data retention (ZDR), where the classification matters on certain models, follows the same rule.